An answer like "depends on the job" cannot be turned into a structured margin rule, so Claude keeps it in the speaker's words and adds it to the setup's gaps list of missing items. Answers that do fit become a `default` margin with overrides under `by_customer` and `by_job_type`. The person answering only talks about their usual margin and its exceptions, and is never asked for JSON. This is how the `onboarding` skill of Claude for Manufacturing fills in the shape of `MFG_MARGIN_RULES`.